A crop-planning tool has a settings file with one model-name entry per cloud, and its developer is filling in the rows for Claude Fable 5.2.

Nearly every row gets the same string, `claude-fable-5-2`. That ID works on:

- the Claude API, for all customers
- Claude Platform on AWS
- Claude Models on Google Cloud (Anthropic managed)
- Claude Models on Google Cloud (Google managed)
- Claude in Microsoft Foundry, running on Anthropic infrastructure

Amazon Bedrock is the row that differs. Claude Fable 5.2 is offered there too, but it is addressed through an inference profile ID such as `global.anthropic.claude-fable-5-2`, and only on the `bedrock-runtime` endpoint. The settings file should keep Claude Platform on AWS and Amazon Bedrock as separate entries, since they name the model differently.